Claude Haiku 4.5 is an exception to watch for with programmatic tool calling, the Claude API feature that lets Claude call your tools from code in a code execution container. The feature requires tool version `code_execution_20260120` or later, and Claude Haiku 4.5 accepts those versions, but it still does not support programmatic tool calling. To avoid finding out late, look up the model in the Models API ahead of the request and read its `capabilities.code_execution.supported` value.